# Same configuration, laptop and runner

A developer often tests a configuration for the Anthropic Terraform provider on a laptop before a GitHub Actions job takes it over. On the Claude API, the two places call for different credentials. In both, begin by checking the scope that the managed resources require.

| | Laptop | GitHub Actions job |
|---|---|---|
| Method | `ant auth login` | Workload Identity Federation |
| Credential | The login's profile | A federation profile file |
| How the provider finds it | The login makes it active | `ANTHROPIC_PROFILE` names it |

**On the laptop.** After signing in, there is nothing to export. There may be something to remove, however. `ANTHROPIC_API_KEY`, like any variable earlier in the credential lookup order, outranks the login, so unset it.

**On the runner.** The federation profile identifies four things:

- the federation rule, which decides which runs may authenticate
- the service account that the run acts as
- the organization
- the file containing the job's identity token

A rule can cover one workspace, several or all of them. In the last two cases, the profile file's `workspace_id` setting says which workspace to use.

**A shortcut that fails.** Federation can also be configured through environment variables, but on GitHub Actions that choice makes `terraform apply` fail. The command opens one connection for the plan and a second for the apply, while the API by default honors a GitHub Actions identity token only once. A profile saves the access token, and the second connection depends on that saved token.